**Edits to a mod that don't take effect**

You change a Claude Code mod's code, the mod still runs, and it behaves as though nothing was edited. The explanation is the install step: if the plugin was copied when it was installed, Claude Code executes the copy rather than the files you're editing. During development, start the session against your working directory instead, which is what the `--plugin-dir` flag does. For a mod kept in `./first-mod`, the command is:

```bash
claude --plugin-dir ./first-mod
```